Code that moves from Claude Opus 4.6 to Claude Opus 4.7 or a later model gets a 400 error from the Claude API if it still sends `thinking: {"type": "enabled", "budget_tokens": N}`. The cause is that Claude 4.7 and later models don't support this legacy mechanism, called manual extended thinking. To fix the request, change it to `thinking: {"type": "adaptive"}`, which selects adaptive thinking and leaves the amount of thinking to the model, steered by effort.